**Two candidate vaults compared for a Claude CMEK key**

A company has two Azure Key Vaults and wants one to hold a customer-managed encryption key (CMEK) for Claude. It runs this check on each:

```bash
az keyvault show --name <your-vault-name> \
  --query "{sku:properties.sku.name, rbac:properties.enableRbacAuthorization, purge:properties.enablePurgeProtection, pub:properties.publicNetworkAccess, net:properties.networkAcls.defaultAction, ipRules:properties.networkAcls.ipRules, uri:properties.vaultUri, tenantId:properties.tenantId}"
```

| Field | Vault A | Vault B |
| --- | --- | --- |
| `sku` | `"standard"` | `"premium"` |
| `rbac` | `true` | `true` |
| `purge` | `true` | `false` |
| `pub` | `"Enabled"` | `"Enabled"` |
| `net` | `"Allow"` | `"Deny"` |

Both meet two fixed requirements: `rbac` is `true`, and `pub` is `"Enabled"` (private endpoints aren't supported). Both are in `northcentralus`, which, like `eastus2`, gives the lowest latency.

Vault A passes as is, but its Standard tier permits only the `RSA` type: software-protected, 3072-bit or larger.

Vault B can hold that type too, and its Premium tier adds `RSA-HSM` (hardware-protected RSA, 3072-bit or larger) and `oct-HSM` (hardware-protected 256-bit AES). It needs work, though. Purge protection has to be turned on first, and that change is permanent. Because `net` is `"Deny"`, `ipRules` must list Anthropic's outbound IP addresses, and whoever runs the `az keyvault key` commands must do so from an address the vault permits.

Anthropic strongly recommends AES for every new key, and AES requires Premium, so the company chooses vault B. After the fixes it reruns the check and copies `uri` and `tenantId`.